An accountant at a subscription business spotted that a few customers had been charged twice. Nobody had complained, the site was up, and she wondered whether something so quiet deserved attention from the engineers on call.

According to the investigation checklists of `incident-investigate`, a skill in Anthropic's claude-tag-oncall plugin, it ranks high. One of the severity questions asks whether data, money, or safety is at risk. An incident ranks high even when few users notice if data is being lost, corrupted or exposed, if payments are taken or missed wrongly, or if it has a safety or legal edge. Wrongly taken payments fall in that list, so a small count does not make the double charges minor. Claude uses this reasoning when the team's saved oncall notes don't cover severity or when it must argue for a level.